**Plausible assumptions that fail with Managed Agents in Rust**

Each belief below sounds reasonable and is wrong for Claude Managed Agents in the Anthropic Rust SDK, where the methods are in beta under `client.beta()`.

*"I can pass my parsed JSON to the webhook verifier."* The `body` in `client.beta().webhooks().verify(&body, &headers)?` has to be the raw request body of the delivery. Capture it before any parsing and pass it unchanged.

*"After verifying, I still have to parse the payload."* A successful `verify` hands back the parsed event:

```rust
let event = client.beta().webhooks().verify(&body, &headers)?;
```

The variable `event` is ready to use, and a separate parsing call would repeat work that is already done.

*"A fresh stream will replay what I missed."* With `events` defined as `client.beta().sessions().events()`, the call `events.stream(&session.id)` opens a server-sent events stream that carries only events later than the moment it was opened. That is why you open it before sending the first user message, and it is also why reopening after a dropped connection leaves a gap. The events from the gap are in the session's history, which you read with `events.list(&session.id).auto_pager()`, skipping the IDs you have already handled.

*"`tokio::spawn` covers every slow step."* It is the right place for slow custom tools (tools your program runs for the agent) and for slow approvals, with one exception. When the step is blocking code, for example a synchronous library call or a read from standard input, run it with `spawn_blocking`. The goal in both cases is that the event loop continues to read the stream while the step is in progress.